**Version-qualified resource names in the readiness query**

A version-qualified name such as `sandboxes.v1beta1.agents.x-k8s.io` puts the API version inside the resource type. The self-hosted Claude Managed Agents move to Agent Sandbox `v1beta1` uses four such names in one query, to show whether the GKE cluster is ready for the remaining steps:

```bash
kubectl -n cma get sandboxes.v1beta1.agents.x-k8s.io,sandboxclaims.v1beta1.extensions.agents.x-k8s.io,sandboxtemplates.v1beta1.extensions.agents.x-k8s.io,sandboxwarmpools.v1beta1.extensions.agents.x-k8s.io
```

Proceed the moment it comes back without an error. A `conversion webhook` error during the first few minutes calls for running it again.